**The `case _:` at the bottom of my Python `match` on Claude's `stop_reason` only ever catches `end_turn`, doesn't it?**

No, the wildcard matches every value that has no case of its own. If that branch returns the response text, your code accepts each unlisted stop reason from the Claude Messages API as a complete answer.

That matters when you use structured outputs or strict tools. On models later than Claude 5.5, `schema_enforcement_failed` can signal the rare response that doesn't match your schema. Such a response should be discarded and its tool calls left unrun, so give it an explicit case:

```python
match response.stop_reason:
    # ...cases for tool_use, max_tokens and the rest
    case "schema_enforcement_failed":
        return None  # discard
    case _:
        return next(
            (block.text for block in response.content if block.type == "text"),
            "",
        )
```